**An empty result when joining session and runner metrics**

A Prometheus join between Claude Code session metrics and self-hosted runner metrics comes back empty when it matches on `session_id`. The value under that label on port 9464 is Claude Code's own `session.id`, and no runner series shares it. Match on `ccr_session_id` instead. Should that label be missing from the Claude Code metrics, look at the `OTEL_METRICS_INCLUDE_SESSION_ID` environment variable and confirm it hasn't been set to `false`. This applies to Claude Code self-hosted environments, offered as a public beta to Team and Enterprise plans.